**Matching AWS CloudTrail entries to Claude Code token exchanges**

An organization that sees a session name in its own AWS CloudTrail log can find the Claude Code agent proxy exchange that produced those temporary credentials. The same name is reported by Anthropic's Compliance API (`GET /v1/compliance/activities`) on the `ccr_agent_proxy_anthropic_oidc_token_exchanged` event, in `role_session_name`. The IAM role involved sits beside it in `role_arn`. This lookup works only where the event's `target` is "aws"; on events for "gcp" or other targets, the two fields hold empty strings.